**The "Deploy to environment with validation" example**

"Deploy to environment with validation" is the input validation example in the plugin-dev plugin's command-development reference (`plugin-features-reference.md`, anthropics/claude-plugins-official). A bash line first tests the environment argument `$1` against the allowed list `dev`, `staging` and `prod`, printing `INVALID` when it does not match. A `$IF` block in the prompt then either deploys or reports the invalid environment with the allowed values.

```markdown
---
description: Deploy to environment with validation
argument-hint: [environment]
---

Validate environment: !`echo "$1" | grep -E "^(dev|staging|prod)$" || echo "INVALID"`

$IF($1 in [dev, staging, prod],
  Deploy to $1 environment using validated configuration,
  ERROR: Invalid environment '$1'. Must be one of: dev, staging, prod
)
```